Adding sentences to a shared agent's system prompt comes last among the ways to fix a problem. A skill, a tool result or a deletion is what the central agent team tries first, and it starts from evidence: whoever asks for the prompt change must include the failing eval task behind the request. This procedure is laid down in the CONTRIBUTING-skills.md template of the anthropics/single-agent-loop-kit repository, in which only the central team edits the system prompt.